**Restoring a thread's own param value before resuming**

Suppose a call on an Anthropic TypeScript SDK message thread (beta) overrode one of the thread's params and then stopped. Resuming it, which needs `resumption` enabled and the `resumption-2026-10-08` beta, carries that override forward. Setting the thread's original value through a tool runner's `setMessagesParams()` is not registered as a change, and the same holds for a value that was edited in place. In both situations the method to call is `thread.update()`.